**The `type` field of content blocks, in streaming and non-streaming code**

Each content block in a Messages API response has a `type`, and with Claude Opus 5.6 that field is the way to locate the text. A response can start with `thinking` blocks, so `content[0].text` breaks, as does a stream handler that assumes block one is text. In the Python SDK, filter on the type:

```python
for block in response.content:
    if block.type == "text":
        print(block.text)
```